A ticketing platform wants to keep its login parameters out of the browser's address bar. Its engineer planned to host the request as a file and pass a link to it, then noticed a `false` in Claude's login configuration and assumed that no alternative existed.

In the discovery document for signing in with Claude (in beta), `request_uri_parameter_supported` is `false`. The reason is narrow: `auth.claude.com` won't fetch an authorization request from a URL hosted by the developer, which rules out the hosted file.

A pushed authorization request (PAR) remains available and meets the goal:

1. Send the authorization parameters in the body of a request to `https://auth.claude.com/v1/oauth/par`.
2. Take the `request_uri` that the endpoint returns.
3. Put that value in the authorization URL.

The `request_uri` parameter belongs in the URL only after a PAR, and its value must be the one that PAR returned.